The `chart` field is the Argo CD source form to use for the Claude Enterprise MCP tunnel chart on releases before Argo CD 3.1. A source with this field accepts only a version. To pin the chart that you verified, copy it to a registry that you control and that has immutable tags, and then set the exact version.